**Jamf's documented Claude use cases**

Jamf, the Apple device management and security company, documented 285 use cases for Claude after rolling out Claude Enterprise to its staff. Those use cases came from all 16 of the company's departments, and 98 of them were fully implemented. Anthropic's case study on Jamf states that the company reached this total without compliance exposure or ungoverned sprawl.